On a large codebase, agents that explore code or design architecture during the `/feature-dev` workflow can be slow, and the plugin's README treats this as normal. It adds that agents are run in parallel where that is possible and says the thorough analysis is repaid in better understanding. This guidance belongs to the Feature Development Plugin (feature-dev) in Anthropic's claude-plugins-official repository.